**From comps, precedents and LBO to a branded deck as a Managed Agent**

A team that wants one agent to carry comparable-company analysis, precedent transactions and a leveraged buyout (LBO) analysis all the way to a branded pitch deck can run that workflow as a Claude Managed Agent created through `POST /v1/agents`. The cookbook for doing so is the Pitch Agent template, which Anthropic keeps in the anthropics/financial-services repository on GitHub under `managed-agent-cookbooks/pitch-agent`. The `pitch-agent` Cowork plugin and this template share one source.